**A token was issued, but authorization still failed**

An authorization server may eventually issue a token while Claude has already reported "Authorization with the MCP server failed" for the connector. That happens when 10 seconds pass without a single response byte reaching Claude, since 10 seconds is the longest it waits. The delay can come from the token handler or from a proxy or gateway ahead of it, so measure latency end to end. The cause is a slow `/token` endpoint.